Getting a 400 from Claude Sonnet 5.5 on a desktop control request calls for checking two things: the tool type and the platform. `computer_20251124` fails on Google Cloud and the Claude API yet remains accepted on Amazon Bedrock. For `computer_20250124`, no platform is an option with this model. On Google Cloud and the Claude API, the one accepted form of computer use is the computer toolset:

```json
{"type": "computer_toolset_20260801"}
```